**Two forms of the `content` object (Inference hooks file frames)**

`content` takes one of two forms in a file frame, the upload request that Inference hooks sends to a Claude Enterprise organization's AI security server (file checks are in beta). With `type` `base64`, `data` is the whole file as the upload route received it, in padded base64 per RFC 4648 section 4. With `type` `not_sent`, `reason` is `not_supported` (the upload route doesn't send content), `not_enabled` (the organization hasn't turned content on), or `null` (neither fits).

```json
{"type": "not_sent", "reason": "not_supported"}
```